**Is a project's `hold` or `refuse` still final in Claude Code?**

*I remember that once a repo put `crossSessionInbound` at `hold` in `.claude/settings.json`, nothing could open it back up. Is that still how it works?*

That memory matches Claude Code before v2.1.361. In those versions, a `hold` or `refuse` in `.claude/settings.json` could not be overridden by any other source to let more incoming messages, such as a `SendMessage` from another session, get through.

From v2.1.361, the shared project value stops applying when the key is set by the `--settings` flag, by a `.claude/settings.local.json` that git doesn't track, or by managed settings other than the user-writable Windows HKCU registry. If teammates see different results from the same repository, compare their Claude Code versions.